**`click_and_wait` and `log_action` in a computer use executor**

`click_and_wait` is a Python helper for applications that execute Claude's computer use actions. It clicks, then sleeps for `wait_time` (0.5 by default) so the UI can update, since some applications need time to respond. `log_action` complements it by recording the type, parameters and result of an action, and logging all actions supports later troubleshooting.

```python
def click_and_wait(x, y, wait_time=0.5):
    click_at(x, y)
    time.sleep(wait_time)  # Allow UI to update


import logging


def log_action(action_type, params, result):
    logging.info(f"Action: {action_type}, Params: {params}, Result: {result}")
```